**Design note: an internal administration service for a Claude Enterprise organization**

The service handles three jobs, each through a different Claude Platform API.

**Plugin management.** The Plugins API supplies the plugin inventory, accepts new versions published from our own pipelines, and controls who can use each plugin. It has been out of beta since December 14, 2026. We will leave off the `ce-plugins-2026-09-01` beta header, which obliges every request to include a valid `anthropic-version` header.

**Cost reporting.** Finance wants spending grouped by cost code. The Usage and Cost Analytics API can break down usage and cost by tag, and a cost code is one such tag. The breakdown spans projects along with the chats and sessions outside them. This capability is in beta and limited to eligible Claude Enterprise organizations, so confirming eligibility is the first task.

**Project cleanup.** As of December 11, 2026, the Compliance API can delete projects in the new projects experience, and their files. Deleting such a project removes its remote sessions too, which can affect chats that continue in those sessions. The cleanup job therefore runs in a fixed order: export whatever must be kept, then delete.

**A limit on change history.** If the service later reports on telemetry destinations, the Compliance API Activity Feed will not give full URLs for new events. Since December 16, 2026, `platform_telemetry_destination_created` and `platform_telemetry_destination_updated` record only scheme, host, and any port. Earlier activities retain the complete URL.